**I'm in finance, and a colleague told me that Claude usage in Microsoft Foundry can count against our Azure commitment. Does that hold for everyone?**

It holds under a condition. For eligible customers with a Microsoft Enterprise Agreement, usage of Claude in Microsoft Foundry draws down a Microsoft Azure commitment. Both parts matter: the customer must have the Enterprise Agreement and must be eligible, so the drawdown is not promised to every Azure account. On the invoicing side, Anthropic says that customers of Claude in Microsoft Foundry receive a single consolidated invoice, and that Claude hosted on Azure uses the billing controls that a customer's teams already use.